The type value `agent_toolset_20260401` switches on the built-in toolset in Claude Managed Agents (beta). It goes in an entry of the agent's `tools` at creation time. Once that entry is present, every tool in the set is enabled by default, so none has to be turned on individually. On Amazon Bedrock, the web fetch and web search tools are not available. A Python SDK example:

```python
agent = client.beta.agents.create(
    name="Docs Maintainer",
    model="claude-sonnet-5-6",
    tools=[
        {"type": "agent_toolset_20260401"},
    ],
)
```